Hana analyzes shipments for a furniture wholesaler. She opens some Claude sample programs, finds prompts about self-driving cars stalled in traffic, and wonders whether she must follow that plot and whether the company is real.

The company is fictional. All six programs in the Building blocks code-along of Anthropic's `anthropics/cwc-workshops` repository share one story about Sutro, a made-up robotaxi company in San Francisco. On a Saturday night, fourteen of its cars stop in-lane at Fell & Masonic just before a festival lets out. The README explains that the story is there "so the prompts aren't toys."

Hana doesn't need the story to use the code. The README says, "Swap in your own data and the shape holds." She can run a program as written, see what it prints, and then put her shipment data in place of Sutro's.